**`updateUserContext()` in Zoom Virtual Agent for the web**

`updateUserContext()` refreshes user variables in a Zoom Virtual Agent web integration. The virtual-agent skill of the Zoom plugin, a partner-built Claude plugin in anthropics/knowledge-work-plugins, lists it as step five of the web lifecycle and marks that step optional. It follows the control calls (`open`, `close`, `show`, `hide`, `endChat`) and precedes the removal of listeners during page teardown. The method also appears in the skill's list of web methods.